A QA tester for a mobile banking app receives a vague report that "transfers are broken." She can't tell what the user expected, how to make the failure happen again, or whether it affects one person or everyone.

These gaps match Step 1, Reproduce, of the `/debug` skill in the Engineering plugin from Anthropic's knowledge-work-plugins repository. The skill runs a four-step debugging session, and its first step has three tasks:

- Understand the expected versus the actual behavior.
- Identify exact reproduction steps.
- Determine scope, meaning when the problem started and who is affected.

She can run `/debug` with a description of the transfer problem and begin there. Reproduce comes before the Isolate, Diagnose and Fix steps, and the expected behavior, actual behavior and steps later appear in the Reproduction part of the skill's Debug Report.